For AI agents to reason through multi-step work within a team's own workflows, the work management platform Asana relies on Claude. That claim comes from Asana's listing on the Claude Marketplace, which does not say which Claude model version is involved. The agents that Claude powers in this way carry the product name Asana AI Teammates.